# `parentSettingsBehavior: "merge"` by session type

`parentSettingsBehavior: "merge"`, the opt-in for settings that Claude Desktop passes to Claude Code, is needed for some session types and not others on a machine with client-side managed settings. Set it for Cowork sessions and for Code tab sessions under a Claude apps gateway `cli` policy. A Code tab session over SSH needs it on the remote host. Sessions a developer signs in to through `/login` fetch their policy from the gateway without it.